**Decision guide: subagent spawns or a workflow run in Claude Managed Agents?**

A coordinator agent in Claude Managed Agents (beta) with a `multiagent_20261001` config has two ways to delegate. It can spawn subagents, each working in its own thread, or start a dynamic workflow run, which suits work with many pieces.

**Which agents may be used for each route?** The two routes are configured separately. `subagents` and `workflows` each hold a `predefined_agents` list, and the lists need not match. In the Python value below, where `reviewer` and `test_writer` are existing agents, an engineering lead can spawn a reviewer, a test writer or a copy of itself, but only the reviewer is listed for workflow runs:

```python
multiagent={"type": "multiagent_20261001",
            "subagents": {"type": "enabled", "predefined_agents": [reviewer.id, test_writer.id, {"type": "self"}],
                          "inline_agents": {"type": "disabled"}},
            "workflows": {"type": "enabled", "predefined_agents": [reviewer.id],
                          "inline_agents": {"type": "disabled"}}}
```

**Should delegation stay within those lists?** If so, put `"inline_agents": {"type": "disabled"}` in both blocks, as shown. The coordinator is then limited to the listed agents and uses no inline ones.

**When should the coordinator change route?** Write the threshold into its `system` prompt. A lead that normally sends a change to three reviewers can be told: "When the change touches more files than three reviewers can cover, start a workflow run that gives each file to a Concurrency reviewer instead." For a modest change, the lead edits the code, briefs three reviewer threads and the test writer in parallel, checks the merged findings against the code, and fixes. For a sprawling change, the review step becomes a per-file run.